**GitHub access error on claude.ai for a GHES marketplace**

A GitHub access error, shown when you add a GitHub Enterprise Server (GHES) marketplace from claude.ai, means your own GitHub Enterprise account isn't connected yet. A marketplace is a catalog that Claude Code plugins are installed from. This differs from a policy error on a GHES URL, which points to an organization-level restriction on marketplace sources and needs an admin.